**Before I start: which dependencies does a do-it-yourself Claude tool loop in Go pull in, and what gets set up only once?**

Anthropic's example loop imports one SDK package, `github.com/anthropics/anthropic-sdk-go/v2`, and the rest is standard library: `context`, `encoding/json`, `fmt` and `log`. The client, the tools and the first message are created once, ahead of the loop. Only the request repeats:

```go
client := anthropic.NewClient()
tools := []anthropic.ToolUnionParam{{OfTool: &addTool}}
messages := []anthropic.MessageParam{
    anthropic.NewUserMessage(anthropic.NewTextBlock("What is 2 + 3?")),
}
for {
    resp, err := client.Messages.New(context.Background(), anthropic.MessageNewParams{
        Model:     "claude-opus-5-6",
        MaxTokens: 16000,
        Messages:  messages,
        Tools:     tools,
    })
    // check err, append resp.ToParam(), handle the stop reason
}
```

`addTool` is your `anthropic.ToolParam`. Every pass sends all four fields, with `messages` holding the history so far.